An agentic workflow on the Claude API that searches the web or fetches pages may not need result blocks in the response once they have been consumed. To leave those blocks out, a developer uses web search tool version `web_search_20260318` or web fetch tool version `web_fetch_20260318`. These versions add the parameter for this purpose, `response_inclusion`, and they work without any beta header.